The cabinet supplier has just told Hannah that her order will arrive three weeks late. She has a spreadsheet of chosen materials for the kitchen, yet she has no idea which other jobs are now stuck.

Claude can use a renovation spreadsheet to map out the actual installation sequence and explain each step. Continuing the conversation in which the spreadsheet was made, Hannah asks Claude to walk her through the order of work: what happens first, what cannot start until something else is done, and where contractors typically wait on each other. She then asks what a three-week delay in the cabinet delivery does to the timeline.